**`evaluated_permission` `ask` in a run-following loop**

In Claude Managed Agents (beta), `evaluated_permission` set to `ask` marks a tool call paused for confirmation, which happens under `always_ask`, or under `auto` with no determination. The call waits indefinitely until the client answers. A loop that follows dynamic workflow runs needs a branch that answers each `agent.tool_use`, `agent.mcp_tool_use` or `agent.custom_tool_use` carrying that value. Deny when the loop is unattended. Never write a branch that allows every call, since it would turn `always_ask` into always allow.